The 7-day sales trend in the business-pulse skill of Anthropic's Small Business plugin compares the latest 7 days of sales with the prior 7 days. Under the skill's default thresholds for Revenue & Sales, a change of 0% or more is green, a change from -10% to 0% is yellow, and a change below -10% is red.